A smart home agent adds and removes tool definitions as devices come online. After a backup model answered one turn, the next turn unexpectedly went to `claude-sonnet-5-5` again, the model the agent requests.

Sticky routing is the part of server-side fallback that sends a conversation straight to the fallback model that last answered it. Server-side fallback is in beta (`server-side-fallback-2026-07-01`) on the Claude API and Claude Models on Google Cloud (Anthropic managed). To match, a request must set `fallbacks`, start with the same `system`, `tools` and messages, and name the same model. A changed tool list fails that test.

Two further limits apply. The routing covers one workspace, and it lasts about 1 hour from the latest request that it served, so a household that goes quiet all afternoon outlasts it. Holding `tools` steady allows a match, but the routing remains best effort.